Oluwaseun subscribed to frames in his Windows broadcast-mixing app, and his callback fires, yet the window stays blank. He expected a picture to appear.

With the Zoom Video SDK's Raw Data Pipe, drawing is the app's job. The Zoom plugin's Windows Video SDK page shows that `onRawDataFrameReceived` supplies a `YUVRawDataI420` object. Its dimensions come from `GetStreamWidth()` and `GetStreamHeight()`, and its three planes come from `GetYBuffer()`, `GetUBuffer()` and `GetVBuffer()`:

```cpp
int width = data->GetStreamWidth();
int height = data->GetStreamHeight();

char* yBuffer = data->GetYBuffer();
char* uBuffer = data->GetUBuffer();
char* vBuffer = data->GetVBuffer();
```

Two steps remain for him to write. He has to convert the YUV data to RGB, and then render the result to the window, for example with GDI, DirectX or OpenGL.